At a property management firm, Ingrid's team already has a Model Context Protocol (MCP) client that is connected to Claude and holds working credentials. A colleague writing a new MCP server for maintenance tickets has started copying that same Claude setup into the server so that a tool can draft ticket summaries.

The duplication is unnecessary with MCP sampling, the feature that lets a server ask a connected client to call a language model for it. Sampling moves the AI integration complexity from the server to the client, which often already has the necessary connections and credentials in place, as Ingrid's does. The ticket server keeps to its own job: it gathers the data, writes a prompt and sends a sampling request. The client calls Claude with that prompt and returns the generated text.